The three options after drafting a prompt for Claude differ in how much testing they involve. Option one is to test the prompt once and decide that it is good enough. Option two is to test it a few times and tweak it to handle a corner case or two. Option three is to run it through an evaluation pipeline, meaning automated testing that scores the prompt, and then iterate based on that objective data.